For a private company, the history behind a financial model may have to be estimated. Press releases that state revenue, funding announcements, industry estimates, comparable company data and any obtainable financial statements serve as inputs. They feed a simplified historical file of estimated revenue, key ratios and estimated margins, which can be drawn from comparables when necessary, with every assumption and source written down. This is the private-company procedure in Task 2 of the initiating-coverage skill in anthropics/financial-services.